**Our LLM gateway uses bearer tokens, so in my Claude Code GitHub Actions workflow I only need `ANTHROPIC_AUTH_TOKEN`, correct? Setting an API key too seems redundant.**

You need both variables, each set to the gateway key, plus the base URL:

```yaml
steps:
  - uses: anthropics/claude-code-action@v1
    env:
      ANTHROPIC_BASE_URL: https://llm-gateway.example.com
      ANTHROPIC_API_KEY: ${{ secrets.GATEWAY_API_KEY }}
      ANTHROPIC_AUTH_TOKEN: ${{ secrets.GATEWAY_API_KEY }}
```

They do different jobs. Claude Code puts the `ANTHROPIC_AUTH_TOKEN` value in the `Authorization` header, which is what a bearer-token gateway reads. The action also runs a credential check before it starts Claude Code, and `ANTHROPIC_API_KEY` has to stay so that check passes. Remove any `anthropic_api_key` input from the step, as it overrides the variable, along with the `with` key if that leaves no inputs.